**Do and don't: renewing an MCP tunnel certificate without programmatic access**

These rules apply to MCP tunnels on Claude Platform (research preview) deployed with Docker Compose, where you created the CA and server certificate yourself.

**Do** monitor the server certificate's expiry and renew ahead of it. The signing command below gives the certificate 90 days.

**Don't** look for `renew-cert`. That command belongs to the setup component, which only the programmatic flow has.

**Don't** generate a new CA or server key. Renewal draws on `data/tls.key`, `data/ca.crt`, `data/ca.key` and `data/tls.ext` as they are, and the CA registered in the Claude Console is unchanged.

**Do** work inside `mcp-tunnel/` and export `TUNNEL_DOMAIN` first when the shell is new, because the certificate request puts it in the subject:

```bash
export TUNNEL_DOMAIN=YOUR_TUNNEL_DOMAIN_HERE
openssl req -new -key data/tls.key -out /tmp/server.csr -subj "/CN=${TUNNEL_DOMAIN}"
openssl x509 -req -in /tmp/server.csr -CA data/ca.crt -CAkey data/ca.key \
  -CAcreateserial -out data/tls.crt -days 90 -extfile data/tls.ext
```

**Don't** restart containers for the new `data/tls.crt`. The proxy, which maps tunnel subdomains to your MCP servers, polls `tls.cert_file` and reloads the certificate itself.

**Do** test from Anthropic's side when you want end-to-end confirmation. Attach one of the upstream MCP servers to a Managed Agent or the Messages API and call it. If you deployed the sample server under the `echo` route, its URL is `https://echo.<your-tunnel-domain>/mcp`.